**Q: Repeat part, current routing on file. So rfq-to-quote skips the model and goes straight to pricing?**

Only the first half is correct. The `rfq-to-quote` skill in Anthropic's Claude for Manufacturing plugin does skip step 7, the design step that builds an estimating model in Fusion, for a line that has a current-revision routing, unless the estimator asks for a cross-check. It does not go straight to a price. The skill states that "Skipping step 7 never skips step 8," and step 8 is Gate 3, where the estimator gives a confirmation before hours are computed. For a repeat part, what gets confirmed there is the operation list and the tolerance reading.